**Q: It'd be great if I could drive my web browser from the same Claude Code session I'm coding in. Is there anything for that?**

The feature you want is Claude in Chrome. Claude Code 2.0.72, released December 17, 2025, added it as Claude in Chrome (Beta), so it launched with a beta label. It was introduced to let you control your browser directly from Claude Code. The feature works together with the Chrome extension, which is at https://claude.ai/chrome. To use it you therefore need that extension along with Claude Code 2.0.72 or later, and `claude --version` tells you which version is installed.